Reviewers at a smart-thermostat company want to claim work by adding an `assignee` field to the JSON file Anthropic sent, then dragging the file into an "in progress" folder.

Both steps break the rules for that file. It's a Safety Case file from Enterprise Frontier Safeguards (beta) on Claude Platform, stored at `review-cases/<id>.json` in an Amazon S3 Case bucket, and it asks the team to investigate a set of messages. Don't move or edit it, and don't delete it while `status.type` is `open`.

Anthropic updates the file in place, for example when the Safety Case closes. If Anthropic can't find a valid file, it doesn't write a closed one, so the bucket would never show the closed status.

The team can record assignments in its own tracker, keyed by the case's `rvc_` ID, and write its answer as a separate response file under `review-responses/`.